# Troubleshooting the remote session messages endpoint

These entries cover `GET /v1/compliance/apps/sessions/remote/{session_id}/messages` in the Compliance API, which returns the transcript of a remote session (for example, one run in the cloud) to Claude Enterprise organizations. Requests carry a Compliance Access Key in `x-api-key` and the header `anthropic-version: 2026-10-21`.

**The call returns 404 Not Found.** There are several possible causes: the session is `pending`, the ID matches no session, the session has been deleted, or your key has no read access to the session's organization.

**The call returns 400 Bad Request after a byte cap was added.** Check whether `tool_use_input_max_bytes` or `tool_result_max_bytes` is `0`, which the endpoint refuses. To get the largest blocks available, send `-1`, which selects the server maximum of roughly 1 MiB per string.

**Tool calls or results end abruptly.** Both caps are 10,000 bytes unless you change them, and a block that was cut shows `"truncated": true`. A shortened `tool_use` input will not parse as JSON. Fetch again with larger caps:

```bash
curl --fail-with-body -sS -G \
  "https://api.anthropic.com/v1/compliance/apps/sessions/remote/cse_01WpQrStUvXyZaBcDeFgHjK6/messages" \
  -H "x-api-key: $ANTHROPIC_COMPLIANCE_ACCESS_KEY" \
  -H "anthropic-version: 2026-10-21" \
  --data-urlencode "tool_use_input_max_bytes=-1" \
  --data-urlencode "tool_result_max_bytes=-1"
```

**`sent_by_user_id` is `null`.** This is expected on assistant messages. The field is filled for user messages on agent-owned sessions when the sender is attributable, and stays `null` otherwise.

**The newest messages are not on the first page.** Results run oldest first, with a default `limit` of 100 and a ceiling of 1,000. Add `order=desc`, or continue with `page` and `next_page` as on the list endpoint.